**A setting the request cannot switch on**

Tomás, an IT administrator at a publishing house, sends a request to create a new Workspace for the editorial team. It comes back with status 400, and he suspects the JSON body is malformed. He reformats it twice with no change.

The body of the response has the answer. On the Claude API, Create Workspace (`POST /v1/organizations/workspaces`) reports its specific error code in `error.details.error_code`, and Tomás's reads `access_transparency_required`. This HTTP 400 code means that the request needs Access Transparency, that Access Transparency is off, and that the request itself can't turn it on.

The next step is written in the error's `message` field, which says what to do. Tomás stops adjusting the JSON formatting, prints the `message` from the response, and follows it.